Lunch rush is the wrong moment for a food-truck ordering bot to fail because Claude's earlier reasoning stopped matching the chat. The bot runs Claude Fable 5.1, uses Claude API compaction (beta) and keeps recent turns.

Setting `thinking.block_binding.prefix_mismatch_behavior` to `"drop_block"` lets requests succeed when a condition for kept thinking doesn't hold, such as an edited message or a changed `system`. It requires the `thinking-binding-controls-2026-08-01` header besides `compact-2026-09-04`. In Python:

```python
thinking = {
    "type": "adaptive",
    "block_binding": {"prefix_mismatch_behavior": "drop_block"},
}
```

The loss stays visible. The response lists every dropped block in `input_transformations` with `reason: "prefix_binding_mismatch"`. When an entry's `path` points inside a kept turn, a condition didn't hold for that turn's thinking, so the team can alert on such entries. On Claude Sonnet 5.5 and Claude Haiku 5.5, the setting works only with adaptive thinking.